The first letters of a tool class in the Claude API Java SDK show which endpoint it serves. A name starting with `BetaTool` marks a class for the beta path, `client.beta().messages()`, and its import begins with `com.anthropic.models.beta.messages`. A name in the `Tool*` pattern marks a non-beta class for `client.messages()`, located in `com.anthropic.models.messages`. By that reading, `ToolBash20250124` and `ToolTextEditor20250728` are non-beta tool classes.